# Review: a Claude Code onboarding snippet for a Console organization

A teammate proposed this Bash snippet for new hires, to be followed by the keyless **Sign in with your Console account** choice at `/login` (Claude Code v2.1.242 or later), which saves an OAuth token as an Anthropic profile rather than an API key:

```bash
unset ANTHROPIC_API_KEY
export ANTHROPIC_PROFILE=work
claude
```

**Line 1: keep it.** `ANTHROPIC_API_KEY` should be unset before a keyless sign-in.

**Line 2: add a warning.** The sign-in writes the profile that `ANTHROPIC_PROFILE` names, here `work`. Without the variable, it writes the active profile, or `default`. If `work` is already a federation profile on someone's machine, Claude Code will refuse the sign-in rather than overwrite it.

**Side effect to mention.** The keyless sign-in signs the user out of any claude.ai login stored on the machine. Also tell people that `/logout` reverses the sign-in by removing and revoking the credential it wrote.

**Missing prerequisites.** The snippet begins too late. An invited user must first accept the Console invite, check system requirements, and install Claude Code; logging in with Console credentials comes last. The admin also picks a role at invitation time: **Claude Code**, whose users can create only Claude Code API keys, or **Developer**, whose users can create keys of any kind.

**Conflict with our settings.** Our settings set `forceLoginMethod` to `"console"`, and no settings file sets `forceLoginOrgUUID`. With that combination, a terminal sign-in doesn't show the keyless option until the user retries from the error screen after a failed sign-in. The instructions need to say so, or new hires will look for a choice that isn't on screen.